The `catalyst-calendar` skill belongs to the equity-research vertical plugin in Anthropic's GitHub repository anthropics/financial-services. It builds and maintains a calendar of upcoming catalysts across a coverage universe, meaning the set of companies being tracked. The catalysts named in its description are earnings dates, conferences, product launches, regulatory decisions and macro events. According to that description, the skill "Helps prioritize attention and position ahead of events."